**Reading `"PreToolUse:Write"` and `"merged"` in Claude Code hook telemetry**

A value like `"PreToolUse:Write"` in Claude Code's OpenTelemetry data is a hook's full name with its matcher included, stored as `hook_name`; the event type alone is in `hook_event`. The count of hook commands that matched is `num_hooks`. A `"true"` in `managed_only` signals that no hooks other than managed-policy hooks are permitted. The values `"merged"` and `"policySettings"` are the only two that `hook_source` takes on these records. The events that carry all five attributes are `claude_code.hook_execution_start` and `claude_code.hook_execution_complete`.